Claude Haiku 5.5 has no model-specific rule favoring keep-alive requests, the extra calls that refresh a 5-minute prompt cache. Its cache duration is chosen with the any-model rules. Price is the reason: it reads the cache at 0.1x the input price, compared with 0.05x on Claude Opus 5.5 and Claude Sonnet 5.5, so at list prices each keep-alive request costs twice as much relative to input price. The mechanism itself works, as a `max_tokens: 0` request refreshed the Haiku 5.5 cache in a separate Anthropic test.